A cost-reporting agent queries a cloud provider whose client never transmits the secret key. It uses the key to compute a signature for each request. Moved to Claude Managed Agents with the secret in a vault, the agent has every call refused.

An `environment_variable` credential can't serve this pattern. Inside the sandbox the variable holds an opaque placeholder, and substitution of the real value happens only at egress, once the request has left. A client that derives a request signature from the secret, with AWS SigV4 for example, does the calculation inside the sandbox. It signs with the placeholder, and the service rejects the request.

A custom tool is the route for cases that vault credentials don't fit. The agent emits an allowed `agent.custom_tool_use` event, the developer's orchestrator signs and sends the call with the real secret, and the answer returns as `user.custom_tool_result`.